New users of Claude Code voice dictation get a footer reminder of which key to press. It is displayed only with an empty prompt, only for the first three sessions in which dictation is enabled, and not at all if a custom status line is set up. Switching between tap mode and hold mode leaves the wording unchanged, whereas rebinding `voice:pushToTalk` updates it. The reminder reads `hold space to speak`.